Claude Code cloud sessions keep running after a Claude Enterprise member is signed out, whether they run on Anthropic's infrastructure or in a self-hosted environment. This holds for the beta Admin API request `POST /v1/organizations/users/{user_id}/sign_out` and for the **Sign out everywhere** action on the Members page. Work that's in progress at that moment, or that starts soon after, can fail, but the session continues. The person's routines that run on a schedule or on GitHub events keep starting new sessions.